A front-end change can travel from accepted idea to build in three moves by the product owner: create a mock from the `intent.md` (the version-controlled proto-spec), refine that mock through iteration, and export it to Claude Code to be built. The mocking happens in Claude Design, labeled beta in Anthropic's AI-native SDLC playbook of August 21, 2026. That playbook presents the flow as the clearest illustration of how its Design stage works.